**Q: In the Claude Messages API browser toolset, does `mouse_move` click once the pointer arrives? I assumed it did, and that `left_mouse_up` was the undo.**

No on both counts. The `mouse_move` action moves the pointer to a viewport coordinate without clicking. A viewport coordinate is a point measured in pixels from the left and top edges of the browser viewport, in the same frame as a full-viewport screenshot.

The `left_mouse_up` action does something separate: it releases the left mouse button at a viewport coordinate. Its partner is `left_mouse_down`, which presses and holds the left button, and pairing those two performs a custom drag. Their tool calls appear as `BrowserMouseMoveToolUseBlock` with `name: "mouse_move"` and `BrowserLeftMouseUpToolUseBlock` with `name: "left_mouse_up"`.